**How to report a vulnerability in the MCP specification or an official SDK**

Security issues in the Model Context Protocol (MCP) project are never reported in public issues, discussions or pull requests. Use these steps instead.

1. **Read the project's `SECURITY.md` before filing.** It says what to include in a report, describes the trust model, and lists what remains in scope. It also names behaviors that are intentional and are not vulnerabilities: stdio command execution, denial of service by a stdio peer, server side effects, and LLM-driven tool invocation.

2. **Identify the affected repository.** If you cannot tell which repository to file against, ask the Security Interest Group in `#security-ig`. That channel is for security questions that are not themselves a report.

3. **Open a private advisory on that repository.** Replace `<repo>` with the repository's name:

```
github.com/modelcontextprotocol/<repo>/security/advisories/new
```

Private vulnerability reporting is enabled on the specification repository and on every official SDK and project repository, so this route is available for each of them.

4. **Let the maintainers coordinate.** The maintainers who receive the report coordinate the fix and the advisory across every affected SDK, so that the advisories are released together. When the root cause lies in the specification, they raise it with the specification maintainers. CVEs, the public identifiers for vulnerabilities, are assigned through GitHub's CNA (CVE Numbering Authority).